**Q: Claude for Government, tenant admin. Where are the tenant-wide settings?**

Open the admin portal, make sure you are in the tenant view, and go to **Settings > Config**. That path takes a Claude for Government tenant administrator to the tenant-level Config page, where you can set defaults for product behavior across the tenant, lock settings so organizations can't change them, and preview how a change would affect each organization.

Check which view you are in before you change anything. The same **Settings > Config** path also exists in the organization view, and there it opens a single organization's Config page instead of the tenant's.